So that an owner understands what became of routine mail, one group in the email digest always ends with the same wording: "filed and archived — nothing needs you; ask to see any category." Above that suffix stands one total broken into categories, with no individual emails listed. The made-up worked example shows 48 messages split into 26 receipts, 11 newsletters, 7 shipping and 4 platform notices. This group is "Handled", from the inbox-manager skill of Anthropic's Small Business plugin.